Handing a Slack channel or workspace back to its inherited value needs an explicit signal, because a field left out of the request simply stays as it was. That signal is `null`, in the Claude Tag API (beta, limited to Claude Enterprise organizations). Before sending it, check what the stored value was holding back. If it was `false`, Claude might turn on. If it was a `restrict` guest policy, the setting that keeps Claude from replying while a Slack guest is there, Claude might begin answering in front of guests.